**Five features that left beta on one day**

A beta header is a request header that opts a caller into a feature still in beta. On December 17, 2024, five Claude API features stopped requiring one.

The Models API was the discovery tool in the group. It lets a program query which models are available, validate a model ID, and resolve a model alias to its canonical model ID.

The Message Batches API had been in beta since October 8, 2024. It processes large batches of messages asynchronously, and the release priced that work at 50 percent of the standard API cost. A delete endpoint followed two days later, on December 19.

The Token counting API calculates the token count of a message before it is sent to Claude. Token counting had first appeared on November 1, 2024.

Prompt caching stores prompt content for reuse. Anthropic's announcement put the savings at up to 90 percent in cost and up to 80 percent in latency. Both figures are ceilings, and the price of a cache read differs by model.

PDF support analyzes the text and the visual content of a document. It began on November 1, 2024, for the new Claude Sonnet 3.5 only, and reached every Claude Sonnet 3.5 model on November 13.

Two official SDKs arrived that same December day at a much earlier stage of maturity: Java and Go, both in alpha. A Java or Go team in late December 2024 therefore had header-free API features and alpha client libraries. The Java SDK advanced to beta on January 31, 2025.